# Design note: a settings screen for organization-level resources

**Scope.** An internal admin screen shows four resources from the beta `client.beta.organization` namespace of the Anthropic TypeScript SDK. For each panel, the design has to settle whether it needs an ID input and whether it gets a Save button. `client` is an SDK client, and `params` stands for a call's request parameters object.

**Compliance settings: no ID input, Save button.** The organization's compliance settings sit at /v1/organizations/compliance_settings. `complianceSettings.retrieve` reads them with GET and `complianceSettings.update` changes them with POST. Neither takes an ID argument, and both return `BetaComplianceSettings`.

**IP allowlist: no ID input, Save button.** This resource has the same shape at /v1/organizations/ip_allowlist. `ipAllowlist.retrieve` is the GET and `ipAllowlist.update` is the POST. Again there is no ID argument, and the return type of both is `BetaIPAllowlist`.

**Organization rate limits: no ID input, read-only.** `rateLimits.list` sends GET /v1/organizations/rate_limits and returns `BetaOrganizationRateLimitsPageCursor`. It is the only method on the organization-level resource, so the panel has no Save button. The workspace-level resource `client.beta.organization.workspaces.rateLimits` is the one that also has `update`.

**Google project data controls: project number input, Save button.** The data controls of a Google provider project are addressed by project number, which is the first argument of both methods. `retrieve` is a GET and `update` is a POST on /v1/organizations/providers/google/projects/{project_number}/data_controls, and each returns `BetaGoogleManagedProjectDataControls`.

**Load calls:**

```ts
const org = client.beta.organization;
const compliance = await org.complianceSettings.retrieve({ ...params });
const allowlist = await org.ipAllowlist.retrieve({ ...params });
const limits = await org.rateLimits.list({ ...params });
const controls = await org.providers.google.projects.dataControls.retrieve(
  projectNumber,
  { ...params },
);
```